Standard curve data with concentrations, OD/absorbance readings and a classification into sample, blank and standard suggest that a file holds ELISA data. A general plate reader file shows other signs: a block-based layout with metadata headers, "Plate", "Well" and "Sample" columns, and well identifiers following the A1-H12 pattern. Both sets of clues guide the attempt at automatic instrument detection in instrument-data-to-allotrope, a skill that Anthropic includes in its Bio-Research plugin.